**After editing `claude_desktop_config.json`**

`claude_desktop_config.json` is the configuration file where Model Context Protocol (MCP) servers are added to Claude for Desktop, under the `mcpServers` key. Once a server entry has been written, such as the "weather" entry for the Ruby tutorial server, two steps remain. The file has to be saved, and Claude for Desktop has to be restarted.